Funding a Claude Console organization with usage credits is a prerequisite for two things, not one. The Claude API is the first, and Workbench is the second. A team that intends to start in Workbench before writing any code against the API therefore still has to purchase usage credits, since both are used only after credits have been added to the organization's balance.